A product manager for an online music school is drafting the flow of its Electron lesson app. She asks the developer whether a student's preferences for the Zoom call should be set up before the student enters the lesson or afterward.

Before, where possible, is the advice of the Zoom plugin for Claude, a partner-built plugin in the anthropics/knowledge-work-plugins repository. Its Electron Meeting SDK lifecycle guidance lists this among the reasons the order of steps matters: "Settings should be applied before meeting join where possible." The recommended seven-step sequence reflects it. Configuring meeting parameters and settings controllers is step three, after the app initializes the SDK wrapper and authenticates with an SDK JWT (JSON Web Token), and before step four, where it joins or starts the meeting through the meeting service.